A wedding-planning assistant on `claude-sonnet-5-5` was told in its second week to quote every price in euros. The app delivered that rule as a mid-conversation system message, a `role: "system"` entry inside `messages`. After the chat history was condensed, dollar figures came back.

The cause is how compaction works on the Claude API (beta header `compact-2026-09-04`). Compaction swaps older turns for a block holding a summary, and system messages among those turns get summarized like any other message. Their text instructions stop applying, and so do any per-message effort levels they set.

The fix is to say it again. An instruction, an effort level or a tool change can each be restated in a new `role: "system"` message, placed directly after the new `user` message of the next request.